Rosa curates a marketplace of Model Context Protocol (MCP) servers. After a sync she finds several entries flagged as removed, and she is unsure whether to keep showing them with a small label or drop them.

The flag is the `"deleted"` value of the `status` field in the MCP Registry (in preview). It typically indicates that the server violated the registry's moderation policy. That policy is permissive, and a violation suggests the server might be spam, malware or illegal. This is the typical meaning, and not a certainty for every entry.

Rosa's marketplace is an aggregator, a downstream consumer of the registry, and aggregators may prefer to remove such servers from their index. The choice stays with her. She decides to keep `status` updated on every sync and exclude `"deleted"` servers from the listings that visitors browse.